Seeing firsthand how a changed prompt can alter what Claude returns is built into every lesson of Anthropic's Prompt Engineering Interactive Tutorial on GitHub (anthropics/courses). Learners can take the lesson's own examples and try out changes to them. For answers, the course provides a key in a Google spreadsheet, linked from its README. The space set aside for the experimenting sits at the bottom of each lesson and is called the "Example Playground".